`initial_events` is what seeds a Claude Managed Agents (beta) session at creation. Without it, creating the session only registers it: no work starts and no sandbox is provisioned by the create call alone. The sandbox, the container where the agent's tools execute, comes up at the point when the session first needs it.